**Preparing an export file before verifying it**

Split the file by organization when it spans several children of a parent organization, since any event whose `organization_uuid` is not the `--org` value fails with exit status `1`. There is no need to strip out unrelated activity types, which are passed over. Events whose log entry (leaf) cannot be rebuilt do fail with `1`: think of a repeated field name, a documented field that is not a string, or an absent or unrecognized Access Transparency `type`. The command applying these rules to the beta transparency log is `axt-verify events FILE`.